**Eight fields that describe a single corporate filing**

Knowing whether an Annual Report, Franchise Tax, Statement of Information or Biennial Statement is on track takes more than a date. Anthropic's claude-for-legal corporate-legal plugin stores eight fields per filing: `type`, `due_date`, `due_basis`, `last_filed`, `last_fee`, `status`, `confirmed_good_standing` and `notes`. The due date uses YYYY-MM-DD, and the basis is a fixed date, an anniversary month or other. Such a record is an item under `filings` in the entity-compliance skill's `compliance-tracker.yaml`.

```yaml
            due_date: "[YYYY-MM-DD]"
            due_basis: "[fixed date / anniversary month / other]"
```